**Our database stores one claude.ai project ID per cost center row. Is that one-to-one mapping safe long term?**

An upgrade can break it. When a classic claude.ai project (ID prefix `claude_proj_`) is upgraded to the new projects experience, new work runs in the upgraded project, and that project has an ID of its own. Projects in the new experience use IDs that start with `chan_`. A system built on Claude Enterprise project tags, the labels such as `cost_code` that group usage and cost in reports, should therefore be able to record the second ID. Leave room in your schema for it, and have your job for the beta Admin API handle the upgraded project's ID as well.